**Authentication in the Asana plugin**

The Asana plugin, which connects Claude Code to Asana for project and task management, authenticates with OAuth. It does so against the user's own Asana account, and its marketplace listing describes this as the means of secure access to the user's workspace data. The OAuth app involved is one the user sets up once, by running `/asana-setup` after installation.